`waypoints/02_protocol_metadata.json` is updated in Step 4 of Anthropic's clinical-trial-protocol skill (anthropics/healthcare repository) after the operations file is written. Claude sets `step_4_status` to "completed", adds sections 9, 10, 11 and 12 to `sections_completed`, sets `protocol_status` to "sections_complete" with final concatenation pending, updates the notes and adds a `waypoint_files` object:

```json
"waypoint_files": {
  "foundation": "02_protocol_foundation.md",
  "intervention": "03_protocol_intervention.md",
  "operations": "04_protocol_operations.md"
}
```